An agency whose browsers can already reach the hosts needed for Claude Desktop sign-in has the same list to check for Claude in Excel, Word, and PowerPoint. The list is the agency's identity provider, its Claude for Government host, and the Claude for Government sign-in service, a separate host supplied by the Anthropic representative. Browser access matters because the default web browser, rather than the Office pane, handles sign-in for Claude for Microsoft 365, which Claude for Government offers in early access.